**VoiceOver goes silent when I type in Claude Docs or move through the text. Did I break a setting?**

Check where you have the doc open, because this matches a known limitation of Claude Docs. In Chrome versions 150 to 152, and in Claude Desktop, VoiceOver doesn't read text as you type it or move through it in a doc. The fix is to use Chrome 153 or later. Safari works for docs as well. If you've been working in Claude Desktop, open the doc in one of those browsers when you need VoiceOver to read the text.